`.claude/hooks/kill-switch.sh` is one of the example Claude Code hooks in Anthropic's GitHub repository anthropics/cwc-long-running-agents, which collects primitives for long-running agents. Its job is to halt every tool call for as long as a file named `./AGENT_STOP` exists. The condition is the presence of that file, and the halt covers all tool calls rather than a chosen subset of them.